`compile_single_rule` adds to an existing ruleset from one plain-English policy sentence in the Claude Cookbook's Python content moderation pipeline ("Content policy enforcement with Claude"). Claude compiles the sentence against the schema, reusing existing derived (model-judged) fields where they fit. The output passes through the same repair loop as full policy compilation, in which validator problems go back to Claude to fix. The additions are then appended as a new version of the ruleset. `active` is the current ruleset.

```python
addition = compile_single_rule(
    "Sign-up bonus offers greater than $1000 must be flagged for review, "
    "and in New Jersey they are blocked outright.",
    active,
    schema,
    context_schema,
)
```